**Decision guide: measuring the Claude Cookbook moderation pipeline**

This guide concerns the Python notebook for "Content policy enforcement with Claude" in the Claude Cookbook, where Claude extracts typed fields from content and a rule engine turns those fields into a decision.

**What does the score measure?** Only extraction is nondeterministic, so an accuracy figure for the whole pipeline is in effect an extraction eval.

**How is it computed?** Each domain includes `samples.jsonl`, a set of submissions paired with the decision expected under that domain's policy. Some submissions have creative images. With `dom` as the loaded domain and `doc` as its ruleset, the loop is:

```python
for s in samples:
    image = dom["dir"] / s["image"] if s.get("image") else None
    f = extract_fields(
        s["submission"], dom["schema"], doc.get("derived_fields", {}), image_path=image
    )
    v = evaluate(doc["rules"], f, s["context"])
    ok = v.decision == s["expected"]
    fired = ", ".join(r.rule_id for r in v.fired) or "—"
```

**Which run should you choose?**

- To confirm cheaply that the notebook works, keep the default, which takes 2 samples from each domain.
- To get the complete table of 22 samples inside the notebook, set `RUN_FULL_EVAL=1` in the environment. A default run takes roughly 10 to 15 minutes and costs about a dollar, and this setting doubles that.
- To get the same full table from a script, run `evaluation/run_eval.py`.

**Where should production effort go?** It should go to the inputs of extraction, and the list of fired rules helps you pick among them.

- When a rule on an ordinary schema field is involved, revise that field's description, since descriptions double as extraction instructions.
- When the rule uses a model-judged field, revise its judge instruction, the prose that defines the answer.
- When the relevant detail sits in a creative, look at image quality.